A marketing coordinator at a furniture retailer runs paid campaigns on five social networks, and her mornings disappear into five separate ad dashboards. She already uses Claude for drafting copy and wonders whether she can handle the advertising from the same place.

Windsor.ai for Social Ads is built for that job. It is a plugin in the Claude marketplace, made by Windsor.ai, that lets users create, change and report on paid social campaigns from Claude. The work passes through Windsor.ai. The plugin covers five ad platforms: Meta Ads (Facebook and Instagram), TikTok Ads, LinkedIn Ads, Pinterest Ads and Snapchat Ads. Since Meta Ads includes both Facebook and Instagram, her placements on those two apps fall under one platform. She starts from the plugin's marketplace page and selects "Add to Claude".